A science teacher uploads an OpenSciEd lesson and expects the tiered handouts to carry over its investigation prompts word for word. The k12-lesson-differentiation skill, from Anthropic's anthropics/k12-teacher-skills repository, directs Claude to do otherwise.

Its copyright guardrail says to always write original content. When the source lesson draws from a named curriculum, such as IM (Illustrative Mathematics) or OpenSciEd, Claude may use it only to understand structure, scope, task context and standards alignment. The skill forbids reproducing these items verbatim from curriculum materials: student-facing text, activity narratives, investigation prompts, comprehension questions and problem contexts. Her handouts are therefore meant to be informed by the lesson's design and standards while using newly written text. Each subject reference file, including `references/science.md`, carries a Copyright line with subject-specific details.